**Q: Does Anthropic offer separate regulatory contact or reporting routes for Claude users in particular regions?**

Yes, for the EU, the UK and Australia. Users in the EU have a designated single point of contact under the DSA, explained in the Help Center article "Designated point of contact for users in the EU."

UK users can report non-compliance with UK OSA duties by following "Report a concern." That includes illegal content safety duties, content reporting obligations, freedom of expression and privacy, or Anthropic's use of proactive technology in breach of its Terms of Service.

Australian users can report non-compliance with the DIS Standard through "Report a Concern: Australian DIS Standard compliance," which also gives information about the role and functions of the eSafety Commissioner.